**Tap mode in Claude Code voice dictation**

Tap mode is one of two ways to record a spoken prompt in the Claude Code CLI. It toggles recording with a single keypress: tap once to start, speak, then tap again to send the prompt. The other option, hold mode, records only while the key is held and has a brief warmup with the default `Space` key. Tap mode has no warmup, and the key does not need to stay down. Like all voice dictation in Claude Code, it requires a Claude.ai account and a local microphone.